The value `2026-10-21` appears in the example request for updating an API key through the Claude API, where it is sent as a header and not as part of the URL or the JSON body. The header that carries it is `anthropic-version`. Update API Key, the endpoint at `POST /v1/organizations/api_keys/{api_key_id}`, defines that header as an optional string.

```
anthropic-version: 2026-10-21
```